**Allow "Automatically approve" mode**

Allow "Automatically approve" mode is an organization setting that applies to the new unified Claude experience (Chat and Cowork unified, the merged chat and Cowork experience on Enterprise plans). When an admin turns it off, users can't let Claude approve actions on its own. The user must approve each action, including using tools, editing files, and browsing websites.